MCP tool calls in Claude Managed Agents (beta), meaning calls to tools exposed by a connected MCP server, are routed through an Anthropic-side proxy. The proxy fetches the credential from the vault, the store where Anthropic manages credentials for you, and adds it to the outbound request. The token therefore reaches the MCP server without ever being placed in the session's sandbox.